A buyer sitting in on a scrap review hears that the bad castings group together somehow and wants to know whether that makes it her supplier's problem. The clustering check in the root-cause-capa skill of Anthropic's Claude for Manufacturing plugin lists what each grouping would point at, with the comparison computed rather than eyeballed:

- **Material lot:** the supplier. This is the signal that routes into what the skill calls Chain 5.
- **Shift:** training, staffing, a handover, or an environmental swing overnight.
- **Operator:** training or a work-instruction gap, to be handled with care.
- **Machine or cell:** equipment condition, tooling, or a setup.
- **Position relative to a tool change:** tool wear, which usually also shows as a trend rather than a cluster.

Of the five, material lot is the grouping that points at the supplier.